Reloading the page while a command awaits approval loses nothing in the assistant-ui quickstart for Claude Managed Agents (Anthropic's claude-quickstarts repository), since the session's event log, and not the browser, records the pending request. What the user sees is a terminal card with the exact `bash` command, an Allow button, and a Deny button that accepts an optional note. Two changes made by the reducer produce this approval gate: a message status of `requires-action`, and `approval: { id }` on the tool-call part.